An operations director studies her downtime figures and notices something odd. Her crews are quick with a wrench, yet machines still stay out of production for hours.

The breakdown-diagnosis skill in Claude for Manufacturing is built on a premise that addresses this. It states that "the largest component of MTTR is usually not the repair, it is working out what is wrong." MTTR is mean time to repair, and every minute a machine stays down, the plant is not producing.

According to the skill, a technician has five sources of evidence available and time to assemble none of them, and the skill exists to fill that gap. It has Claude pull the evidence together, including sensor readings, maintenance history, photos and the manual's troubleshooting tree, and then rank the likely causes.